**Q: Need a Docker-based starting point for computer use. Options in claude-quickstarts?**

The computer-use-best-practices quickstart won't fit, since it runs locally on macOS only and treats a containerized variant as out of scope. Its README points to two other projects in the anthropics/claude-quickstarts repository for a minimal containerized starting point. The Computer Use Demo uses Docker plus an X11 desktop. The Browser Use Demo uses Docker plus Playwright and is browser-only. Choose the Computer Use Demo if you want a desktop in the container, and the Browser Use Demo if a browser is all Claude needs to operate.